Every few weeks a data engineer hand-writes another small cloud function to reshape records, and each one costs him days. Satispay, the Italian payment network, automated this job, according to Anthropic's case study. Its data transformation AWS Lambda functions, once written by hand, were generated from a specification by an internal subagent, a packaged Claude agent for a particular job, connected to an MCP (Model Context Protocol) server. Build time fell from three to five days to under an hour. The subagent was one of several reusable assets that Satispay's engineers built around Claude. Standard Java scaffolding for new services and tests started from an encoded pattern instead of a blank file, and modernization approaches were packaged into subagents so that the next team inherited the work.